**Screenshot pixels: the unit for every position**

Screenshot pixel space is the single frame of reference in the Claude API computer use toolset, `computer_toolset_20260801`. The origin is the top left of the full-display screenshots you return. It covers each `coordinate`, `start_coordinate` and `region`, plus the `[x, y]` that `cursor_position` (input `{}`) reports as text, such as `X=512, Y=384`. A `zoom` does not shift this frame: later coordinates still refer to the full screenshot. If you downscale screenshots before sending them, scale Claude's coordinates back up before acting on the real display.